"Common Issues" is a troubleshooting page for the Zoom Meeting SDK on Electron. It belongs to the Zoom plugin for Claude, which is kept in the partner-built folder of the anthropics/knowledge-work-plugins repository on GitHub. The page sorts problems into four categories. The first is an SDK that initializes but fails to join a meeting, the second is native addon load failures, the third is callback silence or partial feature behavior, and the fourth is raw data instability. Each category comes with three short checks or remedies.